Sofia, a front-end developer, has Claude's finished proposal showing in a panel beside her Claude Code conversation. The fourth line suggests a library her team dropped last year. She wants to object to that line alone and then let the work go ahead.

The panel is the plan sidebar, which `/plan` can open in Claude Code v2.1.346 or later when the session starts in fullscreen mode in a terminal at least 110 columns wide. Once the plan is ready, it is controlled with keys pressed in the empty prompt input.

To leave a comment, Sofia presses `→`, moves to the fourth line with `↑` and `↓`, types her note, and presses `Enter`. To carry out the plan, she presses `Enter` with nothing typed in the prompt input. Since that keypress starts the work, she comments first.